Bringing a pre-1.0 Claude API integration up to date in Python means dealing with the SDK's switch from `httpx` to `httpx2`, since `httpx` objects are rejected or fail at request time on version 1.0 and later. Help comes in two forms. For written guidance, read the v1 migration guide, `MIGRATION.md`, in the GitHub repository anthropics/anthropic-sdk-python. For a command, use `/claude-api upgrade python`.